Property descriptions on a real-estate site need to look alike, but the ones drafted through the Claude API vary: one is a paragraph, and the next has headings and bullets. The developer wants to know which levers exist before rewriting the prompt.

Four prompting techniques are particularly effective for steering the format of responses from current Claude models:

1. **Say what to do rather than what not to do.** Ask for smoothly flowing prose paragraphs instead of banning Markdown.
2. **Use XML format indicators.** Name a tag, such as `<smoothly_flowing_prose_paragraphs>`, for Claude to write its prose inside.
3. **Match the prompt's style to the desired output.** A prompt's formatting might influence the reply, so removing Markdown from it can reduce Markdown in the result.
4. **Write detailed prompts for specific preferences.** Give explicit guidance on headings, bold text and lists.

Depending on the model, a very strict detailed prompt can suppress structure that the content needs.